**A secret changed: which Ruby call swaps it in? (Claude Managed Agents)**

Start by asking where the old secret lives. OAuth tokens for an MCP server are kept in a vault credential, so new ones go in through `client.beta.vaults.credentials.update`. A token for a GitHub repository that a session has mounted is kept on the session resource, in its `authorization_token` field, and the method that changes it is `client.beta.sessions.resources.update`. Both calls belong to the beta Managed Agents surface of the Ruby SDK and work on objects that already exist.

```ruby
# Repository token on a session
client.beta.sessions.resources.update(repo_resource_id, session_id: session.id,
  authorization_token: "ghp_your_new_github_token")

# Tokens in a vault credential
client.beta.vaults.credentials.update(credential.id, vault_id: vault.id,
  auth: {type: "mcp_oauth", access_token: "xoxp-new-...",
         expires_at: "2026-05-15T00:00:00Z",
         refresh: {refresh_token: "xoxe-1-new-..."}})
```